**Merging several script outputs into one audit report**

When an audit needs a security scan, a performance analysis and a best practices check, a Claude Code plugin can run all three from one slash command. Each check gets a labelled part of the prompt and a line of inline bash that calls a plugin script on the directory given as `$1`:

```markdown
**Performance analysis:**
!`bash ${CLAUDE_PLUGIN_ROOT}/scripts/perf-analyze.sh $1`
```

Claude is then told to combine the results, covering critical issues, optimization opportunities, vulnerabilities with fixes, and an overall health score. The command declares `model: sonnet` and `allowed-tools: Bash(*)`. This is `commands/full-audit.md`, titled "Script-Based Analysis" in the plugin-dev command-development skill of claude-plugins-official.